**Requesting a Mantle model that your AWS account can't access**

An AWS account may lack access to a model that Claude Code asks for on Mantle, an Amazon Bedrock endpoint with its own model lineup. Access is something you request from your AWS account team. Two conditions identify this situation: your credentials are valid, and the error message mentions no IAM action, such as one beginning with `bedrock-mantle:`. The error itself reaches Claude Code as a `403` from the Mantle endpoint.